**The value-creation command in Anthropic's private-equity plugin**

Anthropic's GitHub repository anthropics/financial-services, titled "Claude for Financial Services," holds reference agents, skills and data connectors for investment banking, equity research, private equity and wealth management. Its vertical plugins bundle skills, slash commands and data connectors by financial-services vertical. One of those bundles is the private-equity plugin, and among its slash commands is value-creation, defined in `plugins/vertical-plugins/private-equity/commands/value-creation.md`.

The file opens with a short header that describes the command and the argument it accepts:

```
---
description: Build a post-acquisition value creation plan
argument-hint: "[company name]"
---
```

The description places the command after a deal has closed: its purpose is a plan for the post-acquisition period. The argument hint shows that a company name can be passed along with the command, and that name is optional.

Below the header, the instructions are brief. Claude is told to load the `value-creation-plan` skill and to structure a value creation roadmap. That roadmap has three named parts: an EBITDA bridge, a 100-day plan and a KPI dashboard. The command file itself spells out no method for building these parts; it names the skill and the components.

A final instruction covers the input. When a company name has been provided, Claude uses it. When none has been given, Claude asks the user for the target company details.

The repository's README states that its agents draft analyst work product for review by a qualified professional, that every output is staged for human sign-off, and that nothing in the repository is investment, legal, tax or accounting advice.